**32 bytes, SHA-256 and 16 bytes: building a Zoom PKCE challenge**

Thirty-two random bytes become the PKCE code verifier through `crypto.randomBytes(32).toString('hex')`, and sixteen random bytes become the state through `crypto.randomBytes(16).toString('hex')`. The code challenge is derived from the verifier by hashing:

```javascript
const challenge = crypto.createHash('sha256')
  .update(verifier)
  .digest('base64url');
```

All three are produced in the `/api/auth/challenge` route of an Express backend. That backend is part of the In-Client OAuth with PKCE example in the `zoom-apps-sdk` skill of the partner-built Zoom plugin, in Anthropic's `knowledge-work-plugins` GitHub repository.